**Q: A colleague told me that with Adspirer you just describe your goal in chat instead of clicking through ad dashboards. Is she right?**

She is. The listing for the Adspirer Ads & Performance Marketing Agent, a plugin on the Claude marketplace, puts it this way: "Create campaigns through conversation, not dashboards." You state an objective, and the agent turns it into campaigns. The example given is "more demos under a $50 cost-per-lead", where cost-per-lead is the ad spend needed to get one prospective customer. According to the listing, Adspirer turns an objective like that into well-structured campaigns. Those new campaigns begin in a paused state, so they do not go live without you.